# Troubleshooting: quiet behavior changes after upgrading the Anthropic Python SDK from `0.x` to v1

## Traces or HTTP mocks no longer show SDK requests

Version 1 sends its traffic through `httpx2`, a fork of `httpx`. Tools that hook `httpx` itself keep working and give no sign that they now miss these requests. This applies to OpenTelemetry and Sentry `httpx` instrumentation and to `respx`, `pytest-httpx` and `vcrpy`. Run `httpx2.alias_httpx()`, and run it early: the call has to happen before any module imports `httpx`.

## A branch for message streams stopped running

`client.messages.stream()` yields a `MessageStream`, which is not a subclass of `Stream`. A compatibility shim in `0.x` let `isinstance()` checks pass with a `DeprecationWarning`. That shim is gone, and the check returns `False`.

```python
from anthropic.lib.streaming import MessageStream

if isinstance(obj, MessageStream):
    ...
```

Keep `Stream` only when you mean a raw `create(stream=True)` stream.

## One of two similar headers is missing

Header names now match without regard to case. If `default_headers` and `extra_headers` contain two casings of one name, the later entry replaces the earlier one and a single line is sent. To deliver both values, join them with a comma yourself. A related header change is not quiet: a `bytes` value raises an error, so convert it to `str` with `.decode()`.

## An Amazon Bedrock stream lacks an event

The `0.x` releases yielded every streaming event that the Bedrock API returned. Version 1 skips the unknown ones. Only one affected case is known, the `amazon-bedrock-invocationMetrics` event. If your code consumed that event, the maintainers ask you to open an issue.